An onboarding specialist has twelve people starting Monday. Her company's staff have made many tools with Claude, and she wants newcomers to see the few that matter first.

Featuring on the company's Explore page does this. Explore is the page in Claude where coworkers find shared artifacts, the things people make by describing them to Claude. As a team makes more artifacts, the most useful ones can get harder to find, so she can ask an admin to feature them at the top of the page, such as those new hires should see first.

Suppose one tool she wants was never added by its creator. Owners, admins and people they choose can still feature it, unless the creator turned off "Show on Explore." The creator can also take their own work off the page, as anyone can.